# Help desk reply: "My compliance key sees pending connector requests but can't deny them"

Hi Dana,

That's the expected behavior. In Claude Enterprise, a Compliance Access Key with `read:compliance_org_data` can read connector requests through the Admin API's Connectors API while the Compliance API is on, but it has no way to decide them. Approving, denying, and setting or removing a block all need an Enterprise Admin API key with the write scope for connector requests. Plugins follow the same pattern: creating, changing or deleting them, or editing installation or marketplace settings, needs an Enterprise Admin API key with `write:plugins`.

Once the denial has been made with the right key, you can verify it in two places.

**In the Connectors API** (beta; not available if HIPAA readiness is enabled), your existing key is enough:

```bash
curl --fail-with-body -sS \
  "https://api.anthropic.com/v1/organizations/connector_requests/$DIRECTORY_CONNECTOR_ID" \
  -H "x-api-key: $ANTHROPIC_COMPLIANCE_ACCESS_KEY" \
  -H "anthropic-version: 2026-10-21" \
  -H "anthropic-beta: ce-connectors-2026-09-16"
```

The entry covers one connector that current members asked for. It shows who decided and a status of `pending`, `approved` or `denied`. Append `/requesters` to get a separate entry for each time a current member asked.

**In the Activity Feed,** which needs `read:compliance_activities` or `read:org_audit`, look in the admin key's organization for `admin_connector_request_resolved` with the key as an `api_actor`. Search for `decision` equal to `dismissed`, which is the feed's word for a denial whether a key or an owner made it. A key's approval would read `approved`. The `resolved_count` field tells you how many waiting members the decision answered. If a write changes nothing, no activity is logged for it.

Regards,
Platform support desk